While tidying a library catalog bot, a Go developer moves MCP setup into a helper that connects to the server, collects its tools, closes the connection and returns the list. It looks clean, but the connection is gone before Claude has called a single tool.

When an MCP server's tools are used in the beta tool runner of the Claude API's Go SDK, the helper that runs the tool use loop automatically, the MCP session must stay open until the runner is done. Each tool is built with `mcp.NewBetaTool(mcpTool, session)`, which takes that session. The fix is to defer the close in the function that also runs the runner:

```go
session, err := mcpClient.Connect(ctx, &mcpsdk.CommandTransport{Command: exec.Command("mcp-server")}, nil)
if err != nil { log.Fatal(err) }
defer session.Close()

// convert tools, create runner, then:
message, err := runner.RunToCompletion(ctx)
```